**Q: I suspect our retros fail because we leave with ten action items and never look at them again. Is that a fair diagnosis?**

Yes, going by the stakeholder-update skill in Anthropic's product-management plugin. For retrospectives (meetings that reflect on what went well, what did not, and what to change), it says to limit action items to 1-3, warning that "More than that and nothing changes." It also says to follow up on action items from previous retros, because people stop engaging if follow-up never happens. The skill adds two more tips: keep the focus on systems and processes rather than individuals, and vary the retro format occasionally so that it does not go stale.